A user who wants answers from their own PDFs, with a citation pointing to the exact passage and a highlight shown in an interactive viewer, is describing what one plugin in the Claude marketplace says it offers. That plugin is CiteLLM. Its maker is Superdocs, and the marketplace marks it as Anthropic verified.